**Doesn't a successful token exchange prove that Anthropic can charge the customer?**

It proves only that a connection exists. Under Linked billing (Claude Platform OAuth, beta), a customer's Claude organization can link before Anthropic is able to bill it, for example when it hasn't set up billing yet. Your success message after the code exchange should therefore say that the customer is linked and shouldn't claim that billing is active.

The gap shows up later: a request billed to such an organization can be refused with `user_profile_not_billable`, which `/v1/messages` reports in `error.details.error_code`. The Claude API refuses the request in that case and never bills you in the customer's place.